Three checks come before moving an authorization server's identifier to a tunnel hostname for a Claude Enterprise MCP tunnel. Look at each other application that validates the identifier. Where tokens contain it, let the MCP server accept the old value and the new one. Where the post-sign-in redirect carries an RFC 9207 `iss` value, make it identical to the new identifier, since Claude refuses a sign-in on a mismatch. The identifier is `issuer`, and the method that changes it is split metadata.